**Every click falls up and to the left of its target**

This pattern can appear when an application downsizes screenshots and then applies Claude's numbers unchanged to the larger real display. With screenshots reduced to a third of their width and height, `[200, 100]` from Claude means `[600, 300]` on screen, so scale up first. The rule comes from the Claude API computer use toolset (`computer_toolset_20260801`): `coordinate`, `start_coordinate`, `region` and the `cursor_position` report are all measured in pixels of the returned full-display screenshot, counted from its top-left corner, and a preceding `zoom` leaves that unchanged.